Claude Haiku 5.5 can call your tools from code it runs in a code execution container, a feature known as programmatic tool calling. No other Haiku model is listed for the feature. Support covers the Messages API on all four platforms that offer it: the Claude API, Claude Platform on AWS, Claude Models on Google Cloud (Anthropic managed), and Microsoft Foundry (hosted on Anthropic). Claude Haiku 4.5 accepts `code_execution_20260120` and later tool versions but does not support programmatic tool calling.